An engineer on a travel itinerary product keeps a catalog of every external endpoint that the backend calls, with a short note beside each. She has added the routes used by a new trip-planning agent and wants to know which of them share one data handling status.

The agent runs on Claude Managed Agents (beta), and that product's status applies to three endpoints:

- `/v1/agents`
- `/v1/sessions`
- `/v1/environments`

All three get the same note. Managed Agents is not eligible for zero data retention (ZDR), with an exception for self-hosted Managed Agents under Legacy ZDR. It is also not eligible for HIPAA, across all Managed Agents sub-features. For the sessions entry, she can add that sessions are stateful resources whose transcripts persist until deleted. Tagging only `/v1/sessions` would leave the catalog incomplete, since the agents and environments routes carry the status too.